If a mistyped `/` name reached Claude as ordinary text, with a note saying the command didn't run, the Claude Code session wasn't an interactive terminal. Claude Code v2.1.274 and later behave this way in cloud sessions, cloud scheduled tasks, `-p` runs, Agent SDK applications, the chat panel of the VS Code extension, and the Desktop app's Code tab. A built-in command that can't run there is handled differently and gets a reply that it isn't available. Only an interactive terminal session responds to an unmatched name with `Unknown command`.